**I'm modelling the external key response and typed `attachment` as a boolean and the timestamps as Unix seconds. Any problem with that?**

Both types are wrong. In the Claude API's Create External Key response (`POST /v1/organizations/external_keys`), `attachment` is an object with a `type` field, and `created_at` and `updated_at` are date-time strings. The `geo` field, the data residency geo, is a string too. A sample response shows:

```json
{
  "attachment": {"type": "attached"},
  "created_at": "2024-10-30T23:58:27.427722Z",
  "geo": "us",
  "updated_at": "2024-10-30T23:58:27.427722Z"
}
```

`attachment.type` is `"attached"` when a live or archived workspace uses the key config to encrypt its data; deleted workspaces don't count. The alternative is `"unattached"`, meaning the config is inert and can be deleted. When creating a key, `us` is the only supported `geo`.